A law student who wants a set number of practice questions on one subject, with the results tracked and fed back into a study plan, has a dedicated tool in Anthropic's claude-for-legal repository on GitHub. The practice can be Multistate Bar Examination (MBE) questions, essay prompts or flashcards. The tool that does this is the `session` skill, part of the repository's law-student plugin, which serves students from 1L through bar prep.